**Sanitizing or blocking SVG images from MCP servers**

An SVG file can carry embedded JavaScript or use extended capabilities, so an image is not always passive data. A Model Context Protocol (MCP) consumer has two optional defenses: refusing particular file types, or sanitizing files before display. Caution during both fetching and rendering is required in any case. These provisions come from the security rules for `icons` in revision 2026-07-28 of the specification.